A furniture retailer's assistant explains how to assemble a bookcase. Since the switch to Claude Fable 5.1, a twelve-step procedure arrives as one dense paragraph, and customers lose their place. The prompt still carries a long block demanding flowing prose and forbidding most lists and bold text, added earlier to curb excess Markdown styling.

The block is a likely cause. Depending on the model, a prompt that strict can suppress structure that the content needs, and assembly steps are such content. Claude Fable 5.1 already formats sparingly, so a heavy anti-Markdown instruction pushes in a direction the model leans by default.

On Claude Fable 5.1 there are two recommended options: remove the strict prompt, or use a shorter formatting rule in its place. The retailer's developer can delete the block, rerun the bookcase question, and add a brief rule if some guidance is still wanted.